Every time Dev, a benefits coordinator, asks Claude about a policy, he downloads the latest file from Google Drive and attaches it to the chat. With dozens of policies and templates, the uploading takes longer than the question.

A connector removes that step. In Claude, a connector grants access to a tool the team already uses, and Google Drive is one of them. After Dev connects it, Claude can search and read the policies and templates stored there, so he no longer uploads each file. Claude works with the same permissions Dev has in Drive. Actions are handled with a check that depends on his permission setting: Claude may ask for his approval before doing something such as changing a record.